**Hang on, doesn't a timeout end the call right away? My Ruby code sets a short `timeout` for Claude, yet the request seems to go out again.**

That's the default behavior: the Anthropic Ruby SDK retries requests that time out. Its retry default is up to two retries, so three attempts in all. The exception for a timeout is `Anthropic::Errors::APITimeoutError`, a subclass of `Anthropic::Errors::APIConnectionError`, and its `cause` holds the underlying exception.

For a single attempt, set `max_retries` to 0:

```ruby
anthropic = Anthropic::Client.new

begin
  anthropic.messages.create(
    max_tokens: 1024,
    messages: [{role: "user", content: "Hello, Claude"}],
    model: :"claude-opus-5-6",
    request_options: {timeout: 5, max_retries: 0}
  )
rescue Anthropic::Errors::APITimeoutError => e
  puts(e.cause)
end
```

`max_retries: 0` can also go on `Anthropic::Client.new` to disable retries for every request.